The Task 3 workflow of the initiating-coverage skill, in Anthropic's anthropics/financial-services repository, gives typical weightings for combining valuation methods into a price target. DCF (discounted cash flow) gets 40-60%, with a higher weight when forecasts are reliable. Trading comps get 25-40% and reflect market sentiment. Precedent transactions get 10-25%, kept lower unless M&A is likely.